**Design note: the lifetime of state in a sessionless MCP server**

**Context.** SEP-2567 (created 2026-03-11) removes sessions from the Model Context Protocol (MCP). State that spans calls now lives behind an explicit handle, an ID such as `basket_id` that a tool returns to the model. A server must decide when that state is freed.

**Rejected signal: the end of a session.** In theory a session ending frees its state. SEP-2567 observes that real clients never delivered that signal dependably. Per-app-launch clients never end the session, per-tool-call clients end it constantly, and others end it at moments unrelated to the conversation, such as a page reload or a network blip. Stateless HTTP servers behind load balancers never observe a connection-close at all.

**Insufficient signal: a cleanup tool.** Offering `destroy_basket()` lets a model release resources, but the proposal concedes that a model might forget to call it and leak the state.

**Chosen mechanism: a documented durability policy.** MCP servers already depend on TTL-based expiry for cleanup. A stated policy such as "baskets expire after 24h idle" is that same mechanism made explicit.

**Effect on returning users.** The handle arrives in a tool result and so becomes part of the chat transcript. Any client that saves its chats saves the handle automatically, and a conversation reopened after an app restart, a page reload or on a different device presents it to the model again without additional resumption code.

**Effect on servers without authentication.** There the handle is a bearer token, and anyone who obtains it has access for its lifetime, so the lifetime should be bounded. The value should also carry at least 128 bits of entropy from a cryptographically secure random source (UUIDv4, or 22+ characters of URL-safe base64) and never derive from predictable inputs.